**Q: Isn't the prompt caching floor 1,024 tokens? I was about to pad my short prompts before moving them to Claude Opus 5.6.**

The 1,024 figure is the minimum on Claude Sonnet 5. On Claude Opus 5.6, the minimum cacheable prompt is 512 tokens, so a prompt of 512 tokens or more doesn't need padding to qualify.

The drop also benefits migrations from Claude Opus 4.8, 4.7, 4.6, 4.5 and 4.1, whose minimums were higher than 512. No code change is required for the lower threshold: shorter prompts that fell under the old minimum can be cached on Claude Opus 5.6, provided they reach 512 tokens.